An associate dean asks a librarian whether Anthropic has published anything built for the part of a law school where students represent real people for free.

The librarian points her to Claude for Law School Clinics, the `legal-clinic` plugin in Anthropic's GitHub repository anthropics/claude-for-legal. It is a plugin for law school clinics, which its README defines as the institutions where law students, supervised by clinical professors, provide free legal services to people who can't afford representation. The practice areas it names are immigration, housing, family law, consumer protection, criminal defense and civil rights.

The repository's README says its contents can be installed as a Claude Cowork or Claude Code plugin, or deployed through the Claude Managed Agents API, with the same system prompt and skills either way.